To save calls to its identity provider, a crossword-hint app fetches one signed identity token at boot, keeps it in memory and presents it whenever it needs new Claude API credentials. The first trade succeeds. The second returns `401` with `Authentication failed`.

In Workload Identity Federation (WIF), the JWT sent to `POST /v1/oauth/token` is called the assertion. An assertion that carries a `jti` claim can be exchanged only once, so sending it again counts as a replay. The authentication history page in the Claude Console lists such attempts with the reason `jti_reused`.

The same failure appears in a retry loop that resends one JWT, and in a refresh that rereads a token that has not been rotated. The fix for the crossword app is to drop the saved copy and mint a fresh assertion for each exchange.